**The Capabilities tab of a Claude Enterprise custom role**

The Capabilities tab is where a custom role in a Claude Enterprise organization receives its features, such as chat, Claude Code, Cowork or web search. An admin can enable the appropriate capabilities one by one. The tab also offers two choices that grant everything at once, "All capabilities" and "All generally available." Whichever method is used, a feature that is turned off at the organization level stays unavailable to the role's members.